Linkly's connector for Claude includes four tools for clicks and analytics: `get_analytics`, `get_analytics_by`, `get_clicks` and `export_clicks`. Linkly is a link-management and analytics platform, and the click analytics that its connector offers cover time-series data, breakdowns by country, device and referrer, and raw exports, all read within the user's authenticated Linkly workspace.